**Claude Academy privacy: questions and answers**

**Can my employer watch what I study?**
Only if a course is tied to the company. That happens in three ways: you enrolled while signed in with your company's Claude organization, you imported your history from Skilljar (the platform of Anthropic's old course site) while signed in with it, or you moved a course into it afterward. A course that counts toward your personal account is hidden from every organization.

**Which people at work have access?**
The organization's owners and admins do, as do members whose role includes the Analytics permission.

**What exactly is visible to them?**
They see the courses, your status, your email address or Claude account ID, and three dates: enrollment, finish, and badge earned. Quiz scores, attempts, and time spent are never visible.

**Does my search text go to an outside provider?**
Check beneath the search box. If it reads "Search finds the most relevant pages for what you're looking for," Academy is matching by meaning, and what you type is sent, as you type it, to Google Cloud, an Anthropic service provider, to rank pages. Anthropic doesn't log it or store it in a database, although the search service keeps recent searches in memory to speed up repeats.

**What if that line is missing?**
Search is then keyword-only, and your text reaches neither Google Cloud nor the search service. One case is being signed in with an organization for which semantic search isn't available. Search also drops back to keywords if the service is unavailable.